**Picking up a conversation that began under a different organization**

You resume work that was started under one organization while using credentials from another. Switching models isn't the fix, because the problem can appear on any model. You have two options: use a credential belonging to the original organization, or start a fresh conversation if you have no access to it. Otherwise, Claude Code and the Claude Agent SDK can return a 403 error.